**Q: Custom tool runs about ten minutes, no approvals involved. Basic streaming loop OK for production? (Claude Managed Agents, TypeScript)**

No. Ten minutes is 600 seconds, which is past the 325-second mark, and either of two conditions is enough to call for the reference custom tool loop in a client that real users depend on: a call can need approval, or a call can take over 325 seconds.

The basic loop is a `for await` over `client.beta.sessions.events.stream(session.id)` that answers each `agent.custom_tool_use` event. It does not handle dropped streams or restarts, and it stops on a tool error or a failed send. The reference loop handles those cases by tracking each call through the session's events. It requires `@anthropic-ai/sdk` 1.19.0 or later, and it reruns a tool that was running when the process died, so make yours safe to repeat.